Fatima builds internal tools on a Windows desktop, and her company wants her Claude Code usage billed to its API account. She has been typing the key into each new command window and is tired of repeating it.

A permanent Windows user variable named `ANTHROPIC_API_KEY` solves this, and Claude Code picks the key up from the environment. The steps are:

1. Open System Properties → Advanced → Environment Variables.
2. In the "User variables" area, click "New".
3. Enter `ANTHROPIC_API_KEY` as the variable name.
4. Enter the API key as the variable value.
5. Click OK, then restart the terminal.

Skipping the restart is a common mistake after changing environment variables. With the variable in place, Claude Code uses the key ahead of any subscription login and charges API pay-as-you-go rates to the key's account, even if Fatima is also signed in with a claude.ai subscription.